A .NET developer adding Claude to a desktop inventory program wants typed `catch` blocks in place of a long switch on status numbers.

The C# Claude SDK supplies status exceptions in the `Anthropic.Exceptions` namespace:

| Status | Exception |
| --- | --- |
| 400 | `AnthropicBadRequestException` |
| 401 | `AnthropicUnauthorizedException` |
| 403 | `AnthropicForbiddenException` |
| 404 | `AnthropicNotFoundException` |
| 409 | `AnthropicConflictException` |
| 413 | `AnthropicContentTooLargeException` |
| 422 | `AnthropicUnprocessableEntityException` |
| 429 | `AnthropicRateLimitException` |
| 504 | `AnthropicGatewayTimeoutException` |
| 529 | `AnthropicOverloadedException` |

Two wider classes group whole ranges. `Anthropic4xxException` takes every 4xx, and `Anthropic5xxException` takes every 5xx, such as 500, 504 and 529. Narrower classes go first, since a class also catches its subclasses.

Some statuses are absent from the table. To react to a 402 billing error, the program catches `Anthropic4xxException` and compares its `StatusCode` with 402.